*I assumed that editing a scheduled deployment in Claude Managed Agents meant a PUT or PATCH, as in most REST APIs. What's the actual verb?*

Updates use `POST`, the same verb as creation, and the path tells the two apart:

```
POST /v1/deployments                   # CreateDeployment
POST /v1/deployments/{deployment_id}   # UpdateDeployment
```

The first call creates a scheduled deployment, which runs an agent on a recurring cron schedule. The second changes the configuration of an existing one, identified by its `depl_` ID. In the Python and TypeScript SDKs the methods are `client.beta.deployments.create` and `client.beta.deployments.update`. An archived deployment is immutable, so it can no longer be updated. Both endpoints are in beta and require `anthropic-beta: managed-agents-2026-04-01`, which the SDKs send automatically.